**Isn't `model` only a string when creating an agent in Claude Managed Agents? I can't see where speed or effort settings would go.**

It takes a string or an object. On agent create in Managed Agents (beta), the bare string is shorthand: `model="claude-opus-5-6"` runs at `standard` speed. For more control, pass the full config object, which accepts `speed`, `effort` and `inference_geo` (the geography serving model requests) alongside `id`. Two valid Python values:

```python
model = {"id": "claude-opus-5-5", "speed": "fast"}
model = {"id": "claude-opus-5-6", "effort": "high"}
```

The first turns on fast mode for Claude Opus 5.5, which Managed Agents supports on the Claude API and on Claude Models on Google Cloud (Anthropic managed). The second sets high effort on `claude-opus-5-6`.